For a release-notes generator, a developer wants one helper to read GitHub while the coordinating agent has no GitHub connection. Claude Managed Agents (beta) fits because MCP servers belong to each agent definition, while vault credentials cover the whole session. In the Python SDK, only the researcher declares the server:

```python
research_agent = client.beta.agents.create(
    name="researcher",
    model="claude-haiku-5-5",
    mcp_servers=[
        {"type": "url", "name": "github", "url": "https://api.githubcopilot.com/mcp/"},
    ],
    tools=[{"type": "mcp_toolset", "mcp_server_name": "github"}],
)

lead_agent = client.beta.agents.create(
    name="lead",
    model="claude-opus-5-6",
    tools=[{"type": "agent_toolset_20260401"}],
    multiagent={
        "type": "multiagent_20261001",
        "subagents": {
            "type": "enabled",
            "predefined_agents": [{"type": "agent", "id": research_agent.id}],
        },
    },
)

session = client.beta.sessions.create(
    agent=lead_agent.id,
    environment_id=environment.id,
    vault_ids=[vault.id],
)
```

The lead lists the researcher as a subagent it can delegate to, and gets no GitHub access itself. The vault holding the GitHub credential supplies it to the researcher's thread. The `multiagent_20261001` type is unavailable on Amazon Bedrock.